Code is getting written faster on a VP of engineering's teams, yet releases still feel slow, and he doesn't know where the delay sits. Step 2 of Anthropic's "The path to an AI-native SDLC" (December 17, 2026), called "Find your bottleneck", addresses this. The team maps the path from idea to production for the work it produces, then gathers data from the last one to three months at each stage. It identifies the stage with the longest wait and makes sure that stage has a willing owner with time reserved each week. The step should end with one identified bottleneck that has an owner and a baseline. The article says there is no need to change everything at once: fix the stage with the longest wait with one team, then move to the next.